The plan an organization is on decides how it can provision Google Workspace users into Claude. On a Team plan, the auto-provisioning step of the Google Workspace single sign-on setup is left out, and JIT (just-in-time) provisioning is the available substitute. On an Enterprise plan, or in a Console organization that is eligible, the admin can configure that step in the Claude app in Google Admin. The feature restricted in this way is SCIM provisioning.